# How to update renamed configuration keys for Claude Desktop v2.37337.1

Claude Desktop v2.37337.1 (2026-10-13) removed several former key names from managed configuration, the settings an administrator deploys to devices. These were breaking changes. A leftover name became an unrecognized key, so its setting stopped applying and no deprecation notice appeared.

**Step 1. Rename the extension keys and keep their values.**

| Former name | Current name |
|---|---|
| `isDxtEnabled` | `isDesktopExtensionEnabled` |
| `isDxtSignatureRequired` | `isDesktopExtensionSignatureRequired` |
| `isDxtDirectoryEnabled` | `isDesktopExtensionDirectoryEnabled` |

Under a former name, unsigned extensions load. On standard deployments, extensions are also allowed and the extension directory shows.

**Step 2. Find policies that hold only the former `isDxt*` names.** A macOS profile or Windows user policy of that kind stopped being read as managed configuration, which left the device unmanaged. A Windows machine policy or Linux managed settings file of that kind was reported as a configuration error, and local settings stayed disabled.

**Step 3. On third-party (3P) deployments, rename three more keys.**

| Former name | Current name | Result of keeping the former name |
|---|---|---|
| `enduserAttribution` | `endUserAttribution` | End-user attribution is on, except in the Windows registry, which ignores case and still reads the name |
| `trustBootstrapLocalExec` | `trustBootstrapDelivery` | A `bootstrapUrl` set by device management (on Windows, machine policy only) is trusted without asking each user |
| `inferenceGatewayHeaders` | `inferenceCustomHeaders` | No custom inference headers are sent |

**Step 4. On 3P deployments, replace spellings that stopped being accepted on October 7, 2026.** These are header maps written as a string or list, `inferenceGatewayAuthScheme: "auto"`, the `ask-session` permission value, older `managedMcpServers` entry forms, and the record form of `orgPluginSettings`. The release removed their deprecation notices and began reporting them like any other invalid value. Their replacements appear in the release notes for v1.40609.0.